An estate accountant inherited a messy spreadsheet of a client's U.S. bond holdings. Several rows were blank where the interest terms should have been, and others gave no date for when the bond comes due. Trade prices were of no use to him for this job. He needed the basic terms of each bond.

That kind of information is called reference data, and the ICE Data Services plugin for Claude can look it up. Its marketplace listing says it will "Look up bond reference data including coupon details and maturity dates." Coupon details correspond to his missing interest terms, and maturity dates to his missing due dates. This lookup sits alongside the plugin's trade queries, and `ids_get_reference_data` is one of its six tools.